Convenience can tempt an engineer to check the work queue from the same machine that runs a Claude Managed Agents (beta) self-hosted worker. Queue checks such as `ant beta:environments:work stats` are control-plane calls that need an API key, so this shortcut means placing an organization-scoped credential on that machine. There it becomes exposed to the tool calls that the agent makes. The variable to keep off the worker host is `ANTHROPIC_API_KEY`; set it on a separate machine and run the control-plane calls from there.